A university's course-registration helper was needed for one enrolment period, which has now closed. To mark it as finished, the developer set a `retired` flag in a config file, but the platform itself knows nothing of that flag.

Claude Managed Agents agents are persistent: each one is created once and referenced by ID afterwards. For an agent that has served its purpose, the Java SDK offers an archive call in the beta namespace. It needs only the agent ID, passed to `client.beta().agents().archive(agent.id())`, and it returns an object whose `archivedAt()` value gives the time of archiving.

```java
var archived = client.beta().agents().archive(agent.id());
System.out.println("Archived at: " + archived.archivedAt().orElseThrow());
```

`client` is the Anthropic client, and `agent.id()` is the ID of the registration helper. The `archivedAt()` value is optional, so the code unwraps it with `orElseThrow()` before printing.